A bookkeeper took part in two research interviews with Claude during December 2025. She wanted to learn what the studies found, but she did not want a crowded inbox, and she considered building a mail filter to catch a stream of messages.

Those interviews ran on Anthropic Interviewer, the research survey tool for Claude Free, Pro and Max. For sessions completed in December 2025, Anthropic may send a participant one follow-up email to share the published findings from each research interview that the person takes part in. The count is per interview, so her two interviews could bring two findings emails, one for each. Anthropic says that it may send the message, which means the email is possible but not guaranteed.